Customers who reach the approval page at `auth.claude.com` need to know which product is asking and what it wants. The page tells them with a name, a logo, and a statement of what is being requested. Those details belong to the product's registration with Anthropic, and the same registration is what provides the product's client ID. In Claude Platform OAuth, currently in beta, this registration is known as the OAuth app.